The smb-onboard skill of Anthropic's Small Business plugin places a condition on fonts found on an owner's website: a declared font-family is applied only if it resolves on Google Fonts. When it doesn't, Claude is told to skip it and keep the house default silently. The skill's website-research reference adds two prohibitions: never fight the CSP (content security policy), and never show a broken font as if it worked.